**Getting an array instead of a paragraph**

Gareth builds internal tooling and has been scraping function names out of Claude's prose with fragile regular expressions. He wants a clean list to load into a database.

Claude Code's headless mode, the one-shot `-p` command, can return structured data. Pairing `--output-format json` with `--json-schema` makes Claude constrain its output to match the schema. The matching object lands in the `structured_output` field of the JSON response, where `jq` can pull it out:

```bash
claude -p "Extract the exported function names from src/core/style.js" \
  --output-format json \
  --json-schema '{"type":"object","properties":{"functions":{"type":"array","items":{"type":"string"}}},"required":["functions"]}' \
 | jq '.structured_output.functions'
```

This schema requires a `functions` property holding an array of strings. The command prints that array, ready for Gareth to pipe into his database or another script with no text parsing.